**Lab exercise: from policy file to KMS key for Claude CMEK**

In this exercise you prepare the AWS half of a customer-managed encryption key (CMEK) for Claude, using the AWS CLI.

**Part 1.** Save this as `key-policy.json`, inserting your AWS account ID and your Anthropic organization ID (the UUID without `org_`).

```json
{
  "Version": "2012-10-17",
  "Statement": [
    {
      "Sid": "AccountRootAdmin",
      "Effect": "Allow",
      "Principal": {
        "AWS": "arn:aws:iam::<AWS_ACCOUNT_ID>:root"
      },
      "Action": "kms:*",
      "Resource": "*"
    },
    {
      "Sid": "AllowAnthropicCMEKCrypto",
      "Effect": "Allow",
      "Principal": {
        "AWS": "arn:aws:iam::915198916910:role/anthropic-cmek-client-us"
      },
      "Action": ["kms:Encrypt", "kms:Decrypt"],
      "Resource": "*",
      "Condition": {
        "StringEquals": {
          "kms:EncryptionContext:anthropic:org_uuid": ["<ORGANIZATION_UUID>"]
        }
      }
    },
    {
      "Sid": "AllowAnthropicCMEKDescribe",
      "Effect": "Allow",
      "Principal": {
        "AWS": "arn:aws:iam::915198916910:role/anthropic-cmek-client-us"
      },
      "Action": "kms:DescribeKey",
      "Resource": "*"
    }
  ]
}
```

**Part 2.** Mark who can do what. Your account root gets every KMS action, which amounts to full admin control. This is also why someone using the console wizard leaves "Define key administrative permissions" empty. Anthropic's role gets three actions. Two of them, encrypt and decrypt, depend on the encryption context matching your organization UUID, while `kms:DescribeKey` sits in its own statement with no condition.

**Part 3.** Compare the Anthropic principal with the role ARN on Anthropic's published CMEK page for AWS KMS. If a colleague forwards a role ARN by chat, or one turns up in your inbox, do not put it in the policy.

**Part 4.** Create the key, putting its region in place of `<REGION>`:

```bash
aws kms create-key \
  --region <REGION> \
  --description "Anthropic CMEK" \
  --key-usage ENCRYPT_DECRYPT \
  --policy file://key-policy.json
```

Keep the `KeyMetadata.Arn` value from the output, because adding the key in Claude requires it.